**Q: Our config file maps each model to an ID and a context limit for the first-party Claude API. Do I need a second mapping for Claude Platform on AWS?**

A single mapping covers both. Claude Platform on AWS names models exactly as the first-party Claude API does, so Claude Opus 5.6 is `claude-opus-5-6` in either place. You don't add the `anthropic.` prefix, and you don't look up an ARN (Amazon Resource Name). Those styles belong to Amazon Bedrock, a separate offering in which AWS operates the inference stack.

The limits column carries over as well. Each model's context window, the amount of content it can work with in a request, is the same size on Claude Platform on AWS as on the first-party Claude API.